At a coffee roaster, one Java method builds the Claude request that writes tasting notes for a bag of beans, and it returns a `MessageCreateParams`. A developer wraps it in a loop to cover the whole seasonal range at once, hands each object to `.params(...)`, and finds that it is not accepted.

The Message Batches API, Claude Platform's asynchronous bulk route, has a separate type in the Java SDK for the message settings of each request. `Request.Builder.params(...)` takes only a `BatchCreateParams.Request.Params`. A `MessageCreateParams` does not qualify, however similar its contents.

The fix is a second method that builds the batch type:

```java
BatchCreateParams.Request.builder()
    .customId("request-1")
    .params(BatchCreateParams.Request.Params.builder()
        .model("claude-opus-5-6")
        .maxTokens(16000L)
        .addUserMessage("Write tasting notes for a washed Ethiopian roast")
        .build())
    .build();
```

The class is imported from `com.anthropic.models.messages.batches.BatchCreateParams`.